**Can we keep Anthropic Human Review running as a second pair of eyes alongside Enterprise Frontier Safeguards?**

*We'd like Anthropic's people to double-check whatever our analysts miss. Claude Platform on AWS.*

That combination isn't available. Under Enterprise Frontier Safeguards (EFS, in beta), Anthropic Human Review is always off, and the Claude Console switches it off for the workspace when you save. Human Review means review by a small, specialized team at Anthropic. Once the change takes effect, that team no longer looks at the workspace's new prompts and responses. Reviewing Safety Cases becomes your team's job, using the bucket you selected under **Safety Case and Transcript storage**. Do select a bucket there: an empty setting might fail the save or leave Human Review on.